Hannah inherited a documentation site along with its Claude Code configuration. She added a partner's website to `sandbox.network.allowedDomains`, the list of hosts that commands may reach under Bash sandboxing, but requests to it still fail. She asks Claude why the sandbox network proxy refused the host, and the reason is `host is on the deny list`.

That reason means a deny entry covers the host, and the fix is to remove it. There are two places to look:

- The `sandbox.network.deniedDomains` list, from which she removes the host.
- A `WebFetch(domain:...)` deny rule for that host, which she removes.

If her organization requires Bash sandboxing, fixes belong in `~/.claude/settings.json`, and a setting that managed settings lock can be changed only by an admin.